A Bundle credential in Claude Tag already lets matching requests through Agent Proxy, so pairing it with an allow entry for the same requests is a mistake to avoid. When both match in an Anthropic-hosted environment, the request usually gets the credential. In some channels, such as those with channel-only access, the request can go out without it. An allow entry is a domain entry whose action is `{"type": "allow"}`, added through the Claude Tag API, which is in beta and open only to Claude Enterprise organizations. Don't add one for requests that a credential already matches.